**Q: Our chat app has hit the advisor spending allowance we set for this conversation. What's the off switch?**

Take the advisor tool out of the `tools` array on later Messages API requests. The advisor tool (beta, type `advisor_20260301`) lets your main model, the executor, consult a stronger advisor model. For a budget that spans a conversation, your own code counts the advisor calls and drops the tool at your limit. In Python:

```python
if advisor_calls >= my_limit:
    tools = [t for t in tools if t["type"] != "advisor_20260301"]
```

The `advisor_tool_result` blocks from earlier turns can remain in the message history untouched. One warning applies: if you also send earlier thinking blocks back, removing the tool can return a 400 error, which setting `prefix_mismatch_behavior` to `"drop_block"` avoids.